**Q: Our startup created its Claude API organization a while back. Are the limits we began with permanent, or can they change as we grow?**

They can change. Claude API limits are grouped into usage tiers, and each tier is a bundle of a spend limit (the maximum monthly cost) and rate limits (the maximum requests and tokens per minute). Your organization was placed on a tier automatically, and it can move to a higher tier over time.

The tier applies to the organization, so check the organization's current numbers rather than relying on what you remember from launch day. The Claude Console shows them at https://platform.claude.com/spending/rate-limits and https://platform.claude.com/spending/spend-limits.